When users stare at an empty screen because a Claude model's replies begin with a long stretch of thinking, the wait that matters is time to first visible output. The Claude API lever that targets this wait, on models that accept it, is the setting that turns off up-front thinking alone. Workloads whose replies don't start with a long think gain nothing from it. Quality may drop where it is used, so results need checking on the application's eval.